The zoom-meeting-sdk-macos skill is one of the skills in the partner-built Zoom plugin for Claude, which is kept in the GitHub repository anthropics/knowledge-work-plugins. Its definition file sits at `partner-built/zoom-plugin/skills/meeting-sdk/macos/SKILL.md`. The skill is intended for building native macOS apps that embed Zoom meeting capabilities through the Zoom Meeting SDK, and its opening instruction reads: "Use this skill when building macOS apps with embedded Zoom meeting capabilities."